What sets Claude Code's handling of long-horizon, complex migrations apart from that of other tools is one question that Anthropic takes up in a webinar for professional services delivery teams. Anthropic says viewers will also learn how to deliver full legacy modernizations using Claude Code, and how the best delivery teams put it to work to transform outcomes for their clients. These three subjects make up the "What you'll learn" list of the on-demand session titled "Claude Code for Service Delivery".